**In the pdf skill's ImageMagick crop, I take the x and y values to be the center of the field I'm zooming in on. Is that how it works?**

No, they give the top-left corner of the crop region. The command appears in the zoom-refinement step of Approach B (Visual Estimation) in the pdf skill's FORMS.md, from the anthropics/skills repository:

```bash
magick <page_image> -crop <width>x<height>+<x>+<y> +repage <crop_output.png>
```

`<x>, <y>` is the rough estimate of the field's position minus padding. `<width>, <height>` is the size of the crop, which is the field area plus about 50px of padding on each side. In the example, a "Name" field estimated around (100, 150) is cropped with `300x80+50+120`, so the corner sits at (50, 120). Claude repeats this for each field and groups nearby fields into single crops when possible.